**Describing a function so Claude can request it**

Oren runs a landscaping crew and has a Python function that returns current conditions for a city. So far he runs it himself and pastes the output into his prompt. He'd rather have Claude ask for the data when it needs it.

Tool use in the Claude Messages API fits. Each tool in the request's `tools` list has a `name`, a `description` and an `input_schema` that lays out its inputs. For Claude Sonnet 5.5 with the Anthropic Python SDK:

```python
tools = [
    {
        "name": "weather",
        "description": "Get current weather information for a location.",
        "input_schema": {
            "type": "object",
            "properties": {
                "location": {
                    "type": "string",
                    "description": "The location to get weather for.",
                }
            },
            "required": ["location"],
        },
    }
]
```

The schema is an object with one string property, `location`, marked as required. Oren passes `tools=tools` to `client.messages.create`, and his own code runs the function when Claude requests it.